When plugin components are being implemented in Phase 4, each component type (skills, agents, hooks and the rest) has a file location and format to follow. Anthropic collects the detailed format specifications for all of these types in one reference meant for that phase. The reference is `component-schemas.md`, found in the `references/` folder of the create-cowork-plugin skill, part of the cowork-plugin-management plugin in the GitHub repository anthropics/knowledge-work-plugins.